At least 30 days, counted from when a user's retirement notice appeared, is how long Anthropic says the options for saving Dispatch data will stay. Because that window is limited, someone who used Dispatch in Claude Cowork before its retirement, announced December 11, 2026, should return to the same computer they used with it, open the Claude Desktop app, and go to Settings > Desktop app.